An airline crew-scheduling assistant adds rule changes mid-chat as `role: "system"` messages. Its load balancer on the Claude API sometimes picks Claude Opus 4.7, which rejects such messages with a 400 error, and the developer is tempted to delete them from the database.

Keep them stored. Only select Claude models accept these messages, so build each request in the code that picks the model. For Opus 4.7, leave the system messages out and move any instructions or tool changes it needs into that request's top-level system prompt and tools.

Editing a request this way normally risks the prefix check, which ties a thinking block to the `system`, `tools`, and messages before it. On the Claude API, the change is safe on models without preserved thinking, such as Opus 4.7, because the check skips those models and their blocks. Back on an accepting model, send the original history, system prompt, and tools.